Use cases for the computer use tool on Claude Platform share one trait: they need arbitrary interaction with a graphical user interface (GUI) that more specific tools can't reach. Three typical examples are legacy software that has no API, steps that call for visual verification, and workflows that span multiple desktop apps. In each of them Claude works from screenshots and responds with mouse and keyboard actions.